# Worked example: scoring instruction following in skill-creator

The skill-creator plugin's Post-hoc Analyzer agent explains why one skill won a blind comparison. Its output template uses a document-processing case, which shows how transcript evidence is recorded.

Comparing the two execution transcripts, the analyzer considers how closely each run kept to its skill's instructions, differences in tool use, the points where the loser diverged from optimal behavior, and any errors or recovery attempts. The template summarizes each run under `transcript_insights`:

```json
"transcript_insights": {
  "winner_execution_pattern": "Read skill -> Followed 5-step process -> Used validation script -> Fixed 2 issues -> Produced output",
  "loser_execution_pattern": "Read skill -> Unclear on approach -> Tried 3 different methods -> No validation -> Output had errors"
}
```

Each transcript then gets an instruction-following score from 1 to 10, with specific issues noted. The analyzer checks whether the agent followed explicit instructions, used the provided tools and scripts, missed opportunities to leverage skill content, or added unnecessary steps not in the skill. Both sides receive a `score` and an `issues` list:

```json
"instruction_following": {
  "winner": {
    "score": 9,
    "issues": [
      "Minor: skipped optional logging step"
    ]
  },
  "loser": {
    "score": 6,
    "issues": [
      "Did not use the skill's formatting template",
      "Invented own approach instead of following step 3",
      "Missed the 'always validate output' instruction"
    ]
  }
}
```

For the loser's weaknesses, the analyzer looks for ambiguous instructions behind suboptimal choices, missing tools or scripts that forced workarounds, edge case gaps, and poor error handling that caused failures. The template's sample weaknesses include "No script for validation, agent had to improvise and made errors". The verdict itself goes in `comparison_summary`, which holds `winner`, `winner_skill`, `loser_skill` and `comparator_reasoning`.